**Q: I'm mocking the Claude API's Get User response for tests. I figured `id` is an integer and `added_at` is Unix seconds. Right?**

Neither matches the example response. Get User (`GET /v1/organizations/users/{user_id}`) is the beta organization endpoint that retrieves one member by user ID, and its example shows both values as strings. The `id` starts with the prefix `user_`, and `added_at` is a written-out date and time. In the same example, `type` is `"user"` and `role` is `"admin"`:

```json
{
  "id": "user_01WxYzAbCdEfGhJkMnPqRsTu",
  "added_at": "2024-10-30T23:58:27.427722Z",
  "email": "user@example.com",
  "name": "Jane Doe",
  "role": "admin",
  "type": "user"
}
```

That object works as a starting fixture. Treat `"admin"` as the role of this sample member only.